Partway through an online application, a developer at a national statistics agency is prompted to complete a business check. The agency is building an internal Claude tool for tidying survey metadata, and he isn't sure that a check of this kind suits a government body.

He is in Anthropic's Verification Portal, the site for applying to programs, working on the application for Enterprise Frontier Safeguards (EFS), a beta program that only approved organizations can turn on. When the portal asks a government agency for a business check, the agency shouldn't begin it straight away. It should first ask its Anthropic account team or contact Anthropic support at https://support.claude.com/en/articles/9015913-how-to-get-support.

So he leaves the check unstarted and raises the question through one of those channels. Each government agency applies separately, so a sister agency's application doesn't stand in for his.